Documentation for User Profiles on Claude Platform begins at `https://platform.claude.com/docs/en/manage-claude/user-profiles.md` and branches into five pages, one per task:

- `how-user-profiles-work` says who needs profiles.
- `attribute-requests` has each SDK's code for creating profiles and attributing requests.
- `manage-profiles` has the update and delete code.
- `platforms` gives the rules for each cloud platform.
- `check-eligibility` says which customers are eligible for zero data retention.